Some files can't carry a Microsoft Purview sensitivity label, for example those on a network share, so a label-based rule can't keep the Claude for Office add-in off them. Their location can be used instead. An `access_policies` statement denies `addin.access`, the action that controls whether the add-in runs at all, and gives its `open_file` resource a path prefix to compare:

```json
{ "type": "file_path", "startsWith": "//fileserver/restricted/" }
```

The identifier type here is `file_path`, and the operator is `startsWith`.